For marking text in a PDF, the view-pdf skill of the pdf-viewer plugin favors searching by query over supplying rectangles by hand; the action that auto-finds the text and highlights it is `highlight_text`. Placing new markup is done with `add_annotations`. Changing something already on the page needs its id and type and uses `update_annotations`, while deleting takes an id array passed to `remove_annotations`. All four are annotation actions of the skill's `interact` tool.